Traffic from a karaoke-playlist app's dev machine goes through an in-house gateway named in `ANTHROPIC_BASE_URL`. Its developer wants to clear his saved Claude login before testing a fresh sign-in.

In the `ant` CLI, `ant auth logout` deletes the tokens of the active profile (saved OAuth login), and `--all` deletes every profile. From `ant` 2.9.0 it also revokes the tokens, at the profile's saved `base_url` or else at `ANTHROPIC_BASE_URL`. A proxy or gateway named in that variable would therefore receive them. The safe form hides the variable for one command:

```sh
env -u ANTHROPIC_BASE_URL ant auth logout
```

PowerShell has no `env`, so there the command is:

```powershell
$env:ANTHROPIC_BASE_URL = $null; ant auth logout
```

He should run the PowerShell version in a new window, because it clears the variable in that window.